**Finding out why an External Storage request was refused**

A script that registers or checks a bucket for Enterprise Frontier Safeguards (beta) through the Claude Admin API needs the error code when a request is refused. With Anthropic's SDKs for Python, TypeScript, C#, Go, Java, PHP or Ruby, read the error's text, which contains the full response body, and look for `error.details.error_code`. Searching the text finds nothing in the Rust SDK, whose error text leaves the body out. There, call `error_code()` on the API error. These requests act on an External Storage, the record that Anthropic keeps of your bucket.